Credentials that your code never created can show up when you list a Claude Tag Bundle, because the list covers ones added outside the API, in claude.ai for instance. Some entries, such as those of a type the API can't add, can't be updated or deleted through the Claude Tag API, a beta that only Claude Enterprise organizations can use. They are marked by `read_only` set to `true`, a field spelled `ReadOnly` in C# and Go and `readOnly` in Java and PHP.